**Prompt caching measured on four model and task pairs**

Prompt caching's effect on average token cost per task was measured by Anthropic with each model at its default effort. Without caching, SWE-bench Pro cost 3.3 times as much on Claude Opus 5.5 and 3.1 times as much on Claude Sonnet 5.5. A Claude Managed Agents task set with short sessions cost 1.7 times as much on Claude Haiku 5.5. A small bug-triage agent on Claude Sonnet 5.5 cost 7.3 times as much. These internal results are directional, and shorter loops save less because they re-read less.